An engineering manager is about to roll Claude Code out to her infrastructure team. One senior engineer objects: he does not want an AI tool rewriting files or firing off commands on his laptop without his say.

She can tell him that Claude Code is permission-first by design. File edits, shell commands and external calls are gated by the user's approval. For shell commands there is an additional, optional layer: OS-level sandboxing, meaning isolation enforced by the operating system.

How often Claude asks depends on the permission mode, which Shift+Tab cycles. In `default` it asks before risky edits or commands, and in `plan` it proposes and waits for approval before anything changes. In `acceptEdits`, file edits and common filesystem commands go through without asking, while other shell commands are still checked.